**Q: Can you show me a bill that ap-processor codes without asking, versus one it brings to the owner?**

The coding rules of the ap-processor skill, in Anthropic's small-business plugin, give two made-up examples. The first is a four-line supplier invoice for USD 3,417.02. Lines 1–2 (USD 2,980) show the job reference "Maple St" and go to Materials for that job. Shop consumables (USD 196) go to Shop Supplies as overhead, and freight (USD 241.02) follows the materials it carried to Maple St. No question is raised, because vendor history and printed line references agreed.

The second is a first bill from a new sheet-metal fabricator: USD 8,900, one line reading "fabrication per quote." It goes to the owner with a proposed code of Subcontractor and a note that the vendor has no history and the amount is large enough to matter.